Older TypeScript code that manages Claude Files API uploads may still send the beta header `files-api-2025-04-14`. Current code drops it, because the Files API has left beta. Before making the change, check the installed version of Anthropic's SDK: the header-free form needs 0.119.0 or later. One difference is visible in responses. Requests that send the old header get the `expires_at` field back only when an expiry is set, whereas without it `expires_at` is `null` for a file with no expiry. Listing, metadata, deletion and download all live on `client.files`. The feature is absent from Amazon Bedrock and Google Vertex AI.

```typescript
await client.files.delete("file_011CNha8iCJcU1wXNR6q4V8w");
```